**ProGuard, HTTPS options and system properties in anthropic-sdk-java**

Compatibility with ProGuard, options for HTTPS configuration and env configuration through system properties all landed in Anthropic's Java SDK on 2025-08-05. That day's release also brought a retryable exception, a way to set extra multipart body props, and a `put(String, JsonValue)` method on each of the `QueryParams` and `Headers` types. These six improvements shipped in version 2.3.0.